A product marketer at a small software company spends her week on launch material and help pages. She already uses an AI coding assistant in her terminal, and she wonders whether anyone has stretched such a tool to cover that kind of work, perhaps with several copies of it cooperating.

One Code with Claude session matches her question: "Giving Claude Code Eyes: Building a Local Video Intelligence Pipeline." Its description names two subjects. The first is extending Claude Code's capabilities for creating marketing assets and documentation, which is the output she produces. The second is a "Council of Claude Code instances working together," meaning multiple running copies of Claude Code collaborating.

She can find the session's page on claude.com at this address:

```
https://claude.com/code-with-claude/session/ldn-ext-giving-claude-code-eyes-building-a-local-video-intelligence-pipeline
```